**Limited networking but with package installs, as a file?**

*I want my Managed Agents environment in git: cloud type, restricted network, package managers allowed. Does `ant apply` need some wrapper schema around it?*

No wrapper. An environment file for `ant apply` is simply the environment create body in YAML:

```yaml
# environments/cloud.yaml
name: summarizer-env
config: {type: cloud, networking: {type: limited, allow_package_managers: true}}
```

The `config` object sets `type: cloud`, and `networking` combines `type: limited` with `allow_package_managers: true`. Preview it with `ant apply --dry-run -v environments/cloud.yaml`, then apply it with `ant apply environments/cloud.yaml`. The CLI records the environment's ID in `claude-lock.json`. Make sure `ant --version` reports 2.18.0 or later before relying on this flow.